Bench, computational and clinical scientists in the life sciences who have never worked with AI still meet the requirements for one Claude Academy course, because it asks for no background in AI. Its lessons are short, running from 2 to 7 minutes apiece, and the majority have the learner practice directly in Claude. That course is AI Fluency for Scientists (beta).